An archived environment stops a Claude Managed Agents deployment (beta header `managed-agents-2026-04-01`) from creating its session, and the attempt is recorded like this in part:

```json
"session_id": null,
"error": { "type": "environment_archived_error", "message": "environment `env_01abc` is archived" }
```

The rest of the record says which deployment fired (`deployment_id`), what triggered it (`trigger_context`, such as `{"type": "schedule", "scheduled_at": ...}`), which `agent` was involved by `id` and `version`, and when it was written (`created_at`). It has its own `id`, and its `type` is `"deployment_run"`.